**Q: I'm new to managing Claude for our company. A coworker who uses Cowork sent me a screenshot that says "Update required". What exactly needs updating, and why is it asking?**

Claude Desktop is what needs updating. The HIPAA configuration, an organization setting on Claude Enterprise plans, requires a minimum version of Claude Desktop, the app where Cowork (local mode) runs. The "Update required" message on a managed computer means that the installed version is older than that minimum.

Update Claude Desktop on your coworker's computer to a version that meets the minimum. Any other managed macOS or Windows computer where a member reports the same message is also running a version that is too old for the HIPAA configuration.